Part 4 of the `cold-start-interview` skill, in the legal-clinic plugin of Anthropic's anthropics/claude-for-legal repository, is the seed documents step of a law school clinic's one-time setup. It is budgeted at 3-4 minutes. The skill has Claude ask the supervising professor for three things, "as many as you have": first, the clinic handbook or procedures doc; second, filing guides and local court rules; third, the clinic's intake form, together with a scrubbed example case file if the professor has one. These materials give the plugin's other skills the clinic's own context.